**The property is in the reply, but TypeScript won't let you touch it**

While debugging a garden-planning chatbot, a developer notices a property in Claude's reply that the type definitions don't include. Her first idea is to fetch the raw response and parse the JSON by hand, assuming the client has thrown the property away.

It hasn't. The Anthropic TypeScript SDK (`@anthropic-ai/sdk`) neither validates nor strips extra properties from the API's response, so the value is on the returned object and only the types lack it. Two approaches get past the compiler, shown with the placeholder name `baz`:

```typescript
const message = await client.messages.create({
  max_tokens: 1024,
  messages: [{ role: "user", content: "What grows in shade?" }],
  model: "claude-opus-5-6"
});

// @ts-expect-error baz is undocumented
console.log(message.baz);

// Or cast to the required type
console.log((message as Anthropic.Message & { baz?: string }).baz);
```

Since nothing is validated, the cast gives no guarantee about the value's shape.